**Isn't validation just a dry run of the whole sync?**

*I've been telling my team that an empty `plugin_errors` means the plugin will ship.*

That overstates it. Marketplace validation in the Claude Enterprise Plugins API makes only the content checks that a synchronization starts with, and it runs no content scan. A plugin with no reported errors can still fail or be skipped.

Files that the scan cannot check are one example, since validation reports no error for them. With content scanning on, the outcome depends on the plugin's history. An update to an existing plugin is skipped if the synchronization finds the problem, and the served version stays the same. A plugin new to the marketplace is stored, but its scan ends `errored`, which withholds it from members.